**Q: What does the repo-settings guard on Claude Code self-hosted runners check? I assumed it catches anything risky a repository commits.**

Its scope is narrower than that. The guard, whose mode you set with `--confine-repo-settings`, scans each repository's committed settings for three things:

- A grant that resolves outside the session's own workspace: an `additionalDirectories` entry, an `Edit`, `Write`, or `NotebookEdit` rule in `permissions.allow`, or a `sandbox.filesystem.allowWrite` or `allowRead` entry
- A non-empty `env` block
- An operator-posture override such as `sandbox.enabled: false`

Other repository configuration, such as hooks, `.mcp.json`, or Bash rules, isn't covered. The default mode, `warn`, only logs violations, while `enforce` refuses the session. Self-hosted environments are in public beta on Team and Enterprise plans.